# Administrator's upgrade checklist for Claude Code 2.1.295

Claude Code 2.1.295 was released on October 8, 2026. Each item names who it applies to and what to verify.

- [ ] **Claude apps gateway on Amazon Bedrock: grant `bedrock:CountTokens`.** The gateway switched its source of token counts from a one-token model request to AWS's CountTokens API. `/context` and large file reads use those counts, and the permission is needed to use the API.

- [ ] **Gateways with a `desktop` policy: expect a warning for unknown keys.** A key missing from the gateway's bundled Claude Desktop schema produces a startup warning and is still served. New Claude Desktop settings can be rolled out without upgrading the gateway.

- [ ] **Self-hosted runners: look for reliance on three variables.** The runner stopped passing `CCR_AUTO_MODE_ALLOW`, `CCR_AUTO_MODE_ENVIRONMENT` and `CCR_AUTO_MODE_SOFT_DENY` into a session's environment.

- [ ] **Installs with telemetry disabled: tell users that artifact prompts changed.** The Artifact tool moved to the five permission questions that other installs get. It previously asked ahead of every read of another person's artifact and every data edit. Routine runs, both scheduled and started with Run now, began publishing new private artifacts and updating the user's own without asking, as on other installs.

- [ ] **Claude Tag: read the confirmation when adding a channel manager.** Adding a manager can move the member to Custom roles, and that move can remove their other access. Claude Tag admin settings gained a confirmation that appears before the move is made.